**Questions and answers about Magic Patterns in Claude**

*Which tools come with the Magic Patterns plugin for Claude?*
There are three: `update_design`, `get_design` and `read_files`. Tools are the named operations that a plugin gives Claude to work with. Each of these names is written in lowercase, with an underscore between a verb and a noun: get a design, read files, update a design.

*What is Magic Patterns?*
By the account of its own listing in the Claude marketplace, Magic Patterns is an AI agent, and its specialty is frontend design.

*What does the plugin let someone do?*
It lets a user discuss Magic Patterns designs and iterate on them without leaving Claude. The listing's wording is "Discuss and iterate on Magic Patterns designs directly from Claude." The designs in question are Magic Patterns designs, and Claude is the place from which the discussion and the iteration happen.

*Where can the plugin be found?*
It is listed among the plugins in the Claude marketplace, at claude.com/marketplace/plugins/magic-patterns. That page shows the plugin's name, its short description, an "Add to Claude" link and the list of three tools.

*Who is likely to look for it?*
The plugin suits a person who works on frontend designs with the Magic Patterns agent and wants to talk about those designs, or take them through further iterations, from Claude.